**The server's time limit passes before a response begins**

A slow Claude API request may reach the server's time limit with no response started, and the status in that case can be 500. A request that times out while processing is otherwise associated with 504. Because the status varies, read the error type, which is `timeout_error` in both cases. The streaming Messages API is the recommended choice for long-running Messages API calls.